A release manager replaced the team's signing key last week. Today the login for publishing their MCP server fails, and she is comparing the published value against a note she saved months ago.

The `mcp-publisher` CLI for the official MCP Registry (in preview) gives her a current reference. Each `mcp-publisher login dns` or `mcp-publisher login http` invocation prints the record it expects:

```text
Expected proof record:
v=MCPv1; k=ed25519; p=CmELkdW27Q+pySZRD1ezkXAG/SbeDhGWAjtuKKMKixg=
```

In the published MCPv1 record, whether a DNS TXT record or the `mcp-registry-auth` file, both the algorithm (`k=`) and the public key (`p=`) must match this output. Because she rotated the key, her old note is no longer the right comparison. She should rerun the login command so that she checks against the freshly derived public key.